Subagent delegation in Claude Managed Agents (beta), where the session's agent assigns tasks to other agents, has two limits. Delegation goes one level deep. A session can also have at most 25 child threads at a time, and idle threads are part of that count. Two kinds of thread are left out of the 25: advisor threads, and the threads that belong to a workflow run.